Before recommending a new way of authorizing AI agents, a solutions architect at a consultancy gets a pointed question from a client: who wrote this, and is it just one company's idea?

The method in question is Workload Authorization Grant (WAG), an open standard that lets agents access tools and systems with a traceable identity and scoped access. According to Anthropic's December 8, 2026 announcement, WAG is proposed as an IETF draft, so the architect should describe it as a proposal. Engineers from five companies co-authored it: Anthropic, Defakto, Okta, OpenAI, and Ping Identity. It also rests on familiar ground, because it builds on OAuth, the standard most apps already use to grant access.